Hoping to keep the old header, an engineer on a fitness-coaching app considers moving the Claude key out of the Java builder and into a system property or an environment variable. None of those routes brings `X-Api-Key` back.

In Anthropic SDK releases for Claude API version `2026-10-21`, the key goes out as `Authorization: Bearer <key>` from each of these places:

- The client's key option: `apiKey` in Java, TypeScript and PHP, `api_key` in Python, `api_key:` in Ruby, `ApiKey` in C#, and `option.WithAPIKey` in Go.
- The `ANTHROPIC_API_KEY` environment variable.
- In Java, the `anthropic.apiKey` system property.

`Authorization` is not a new header for most of these SDKs. The auth token option already uses it: `authToken` in Java, TypeScript and PHP, `auth_token` in Python, `auth_token:` in Ruby, and `AuthToken` in C#. In Java, getting `X-Api-Key` means setting it with `putHeader` instead of calling `apiKey`.